# Design note: when an Agent Skills client should read the skill body

**Context.** An Agent Skills client discovers `SKILL.md` files, parses them, discloses them to the model and activates them on demand. Each skill's record holds `location`, the absolute path to its `SKILL.md`. The open question is when to read the body, meaning the markdown that follows the YAML frontmatter.

**Why the timing is flexible.** Disclosure tells the model which skills exist without loading their full content. This is tier 1 of progressive disclosure, the three-tier loading strategy that skills-compatible agents follow, and the body enters the model's context later, at activation.

**Options.**

| | Store the body at discovery | Read from `location` at activation |
| - | - | - |
| Activation speed | Faster | Requires a file read |
| Memory in aggregate | More | Less |
| Changes to skill files between activations | Not reflected in the stored copy | Picked up |

Both are valid. Storing suits a client that puts activation speed first. Reading late suits one that wants a smaller memory footprint or wants edited skill files to take effect at the next activation.

**Base directory.** Resolving a relative path such as `scripts/extract.py` and enumerating a skill's bundled resources both require the skill's base directory. It is the parent directory of `location`, so the client can derive it whenever it is needed.

**Hosted deployments.** An agent in a container or on a remote server can't reach the user's local filesystem, which changes how discovery works for each skill scope. Parsing, disclosure and activation stay the same once the skills are available to the agent.